**What does a Message Batches ID look like, and what shape does the results URL take?**

Going by the output of the Claude Cookbook's Python example for the Message Batches API, published October 8, 2024, batch IDs started with the prefix `msgbatch_`; one of them was `msgbatch_01GgqTz9XzriGNHzTSGZsJJ8`. When that batch had ended, the object returned by `client.beta.messages.batches.retrieve` included a `results_url` following the pattern `https://api.anthropic.com/v1/messages/batches/{batch_id}/results`. For that batch it read:

```
https://api.anthropic.com/v1/messages/batches/msgbatch_01GgqTz9XzriGNHzTSGZsJJ8/results
```

While the same batch was still `in_progress`, its `results_url` was printed as `None`.